**Handing out new instructions after an interrupt**

Say you interrupt an agent in Claude Managed Agents (beta) because it is analyzing the wrong file. To point it at the right one, send the new instruction as a `user.message`, the event type that both starts and continues a session's work. The idle event that reports the stop looks the same as it would after an agent finishes by itself: `session.status_idle`, with `stop_reason.type` set to `end_turn`.